**My understanding is that `claude -p` now warns when a managed hook fails but the run keeps going, and that Windows is more limited here. Correct?**

That is right on both counts. Claude Code 2.1.348 added a warning, written to stderr (the standard error stream), for cases where `claude -p` continues despite a problem with a managed hook. Three problems trigger it: the hook couldn't run, the hook timed out, or the hook returned invalid JSON. On Windows the warning has a condition attached: it appears only with text output in a terminal.